**Q: Filling in the acknowledgements screen of my app. Which license do I credit for the Swift library that plugs Claude into `LanguageModelSession`?**

Apache 2.0. That library is Claude for Foundation Models, the Swift package (currently in beta) that makes Claude usable as a server-side language model in Apple's Foundation Models framework, and its source lives at https://github.com/anthropics/ClaudeForFoundationModels. Keep the license separate from cost in your mind. Apache 2.0 applies to the package, while the requests your app sends to the Claude API are billed to your Anthropic account at standard API pricing. Your organization therefore needs an available credit balance or an active billing method.